**Confirming that a newly uploaded Claude skill works**

To find out whether a custom skill performs the way its author intended, send Claude a few different prompts once the upload is done and see whether the results match expectations. The skill needs to be toggled on, because disabled skills aren't available to Claude, and code execution has to be enabled. Anthropic calls this best practice for skills "Test your skills."